**Turning a lead agent into a coordinator**

An agent in Claude Managed Agents (beta) can hand work to other agents without client-side orchestration code, because a coordinator receives delegation tools automatically. Two routes are enabled separately: subagent threads, and workflow runs for work with many pieces. Both are configured at creation, in a block of type `multiagent_20261001` that the Python SDK's `client.beta.agents.create` accepts as `multiagent`:

```python
multiagent={
    "type": "multiagent_20261001",
    "subagents": {"type": "enabled", "predefined_agents": [{"type": "self"}]},
    "workflows": {"type": "enabled"},
}
```